**App preview in Claude Desktop's Code tab**

App preview lets Claude start a dev server for a project and open it in the Browser pane, the built-in browser of Claude Desktop's Code tab, to check its own changes. It covers frontend web apps and backend servers alike. For a backend, Claude can call API endpoints to test them, read the server logs, and keep iterating on the problems it finds. A preview can be requested from Claude at any point in a session. SSH sessions are the exception, since Claude lacks the Browser pane's tools there.